**Pointing a workspace at your own bucket from the Claude Console**

Traffic that you need stored in your own bucket should start only after the workspace has been switched to that bucket, since the switch takes time to apply. Under Enterprise Frontier Safeguards (EFS) customer-owned storage, which is in beta, the choice is made workspace by workspace, after the bucket's setup test passes. In the Claude Console, go to the Data retention page for the workspace and choose the **Enterprise Frontier Safeguards** card. Your bucket then goes under **Sealed Safety Data storage**, and saving the workspace submits the choice.